When an attempt to delete a Claude Tag Bundle Domain fails, several different error codes can share one HTTP status, so the status alone may not identify the failure. Besides the general Claude API HTTP errors that any method may return, the beta Delete Bundle Domain method has its own codes. A client reads them from the response body at `error.details.error_code`.